`managed-agents-2026-04-01` stands alone in the list of required beta headers for agent configurations in Claude Managed Agents. An agent configuration is a reusable, versioned definition of an agent's persona and capabilities, and the feature is in beta. Requests that work with these configurations must carry this header value, written exactly as follows:

```
managed-agents-2026-04-01
```

No second beta header is listed as required for the feature.